`BetaMessageBatchIndividualResponse` represents the result of a single request inside a beta Message Batch in the Claude Java SDK. Message Batches run Messages API requests asynchronously, and a batch that needs a beta feature uses `client.beta().messages().batches()`. The class is the counterpart of `MessageBatchIndividualResponse` from the non-beta path, with `Beta` added at the front. Batch results arrive in any order, so they are matched to requests by custom ID and never by position.